**File limits for Claude Tag in Slack?**

Claude Tag (Claude working in your Slack workspace) accepts attachments within these limits:

- Images can be up to about 3.75 MB each.
- PDFs can be up to 5 MB each.
- Other files, such as spreadsheets, code, archives and documents, can be up to 100 MB each.
- A single message can carry up to 5 files.

Watch the file count: if you attach more than five files to one message, Claude ignores every file beyond the fifth. An image or PDF above its size limit can't be read.